A tunnel check on a release earlier than 3.0.0 isn't something to improvise during a leak response in Claude Enterprise. For a research preview MCP tunnel whose page says "Use connect tokens for this tunnel" or shows a **Beta token**, ask your Anthropic account team for the check whenever you have to check such a tunnel. One restriction applies while you wait: revoke no certificate until then.